**SCIM deprovisioning kills a person's Admin API keys too, correct?**

*On other systems I've run, tokens die with the account. I'm assuming the same for Claude Enterprise.*

That assumption is wrong here. Admin API keys belong to the organization, not to the user who created them. Deprovisioning the creator through your identity provider, or removing them from the Claude Enterprise organization, ends their own access and leaves their keys working. Time won't retire them either, since a key created in claude.ai does not expire.

A role downgrade has the same non-effect: each key stays active with the scopes it was originally given. Because the secret works for anyone holding a copy, retiring a key takes a deliberate replacement and deletion.